**Q: `rbac_groups().members().create()` and `.delete()` aren't there in the Rust SDK. How do I put a user in a group or take them out?**

The membership methods are named `add` and `remove`. In the Anthropic Rust SDK, membership of an RBAC (role-based access control) group is handled by the beta resource `client.beta().organization().rbac_groups().members()`, which has three methods:

- `add(MemberAddParams)` sends `POST /v1/organizations/rbac_groups/{rbac_group_id}/members` and returns `BetaRbacGroupMember`.
- `remove(MemberRemoveParams)` sends `DELETE /v1/organizations/rbac_groups/{rbac_group_id}/members/{user_id}` and returns `BetaDeletedRbacGroupMember`.
- `list(MemberListParams)` sends `GET /v1/organizations/rbac_groups/{rbac_group_id}/members` and returns `Page<BetaRbacGroupMember>`.

Await the call to get the listed type. The removal path identifies the member by `{user_id}` within the group given by `{rbac_group_id}`.